Two tools make up the tool list of a Claude marketplace plugin meant for building interactive training. The plugin's key use cases are to create a training outline and to list trainings, and the tool names line up with them: one is `generate_course_outline` and the other is `list_courses`. Both belong to the Articulate plugin, which connects Claude to Articulate.